**Clearing formatting from empty cells**

Formatting on empty cells moves the last cell of an Excel sheet, so the sheet can count as larger than its data. Removing that formatting is one way to lighten a workbook for Claude for M365. The cleanup has a risk: every cell that looks empty loses its formatting, even one that forms part of pixel art, so make a saved copy first. The command that does the cleanup is Review, Check Performance.